Automatic recording and recall of memories during work arrived in Claude Code, Anthropic's agentic coding tool for the terminal, in the same release that brought a new Opus model. The changelog describes the memory change as "Claude now automatically records and recalls memories as it works." The model added alongside it was Claude Opus 4.6, and the release carrying both changes was version 2.1.32.